**Q: I'm new to this. I want a chat box on my website that talks to Claude through Amazon Bedrock. Does the web page send the user's text to AWS itself?**

In a typical chat application built on Claude with AWS Bedrock (also called Amazon Bedrock), it does not. The web interface sends the message to your application's own server, and that server makes the request to AWS Bedrock. Suppose a visitor types "Define quantum computing" and clicks Send. The browser passes that text to your server, and the server is the component that contacts Bedrock to have a Claude model generate the reply. The typical design therefore has three parts: the chat interface in the browser, your server, and AWS Bedrock.